A market research tool has an agent that launches two large jobs in one session and also uses an ordinary helper agent. The activity panel mixes all the workers together, and the developer has been guessing ownership from timestamps.

Claude Managed Agents (beta) provides a field for this. Each job is a workflow run, the execution of a multi-agent program the agent wrote, and each of its agents works in a session thread. A run's thread carries that run's `workflow_run_id`, and so does the `session.thread_created` event announcing it.

Threads that belong to no run, along with their `session.thread_created` events, have `workflow_run_id` set to `null` (`None` in the Python SDK; in Go the field is `WorkflowRunID` and the empty value is `""`). The panel groups threads by that value and puts the `null` ones in a separate list.